One worker out of forty is stuck rereading the same PDF in a board-game rulebook comparison tool. The developer copies that worker's ID from the logs, aims a halt signal at it, and watches it carry on unchanged.

In Claude Managed Agents (beta), each agent in a session works in a thread, its own event stream and context. The effect of `user.interrupt` depends on the `session_thread_id` it carries. With no `session_thread_id`, or with the ID of the primary thread, it stops the agent's turn. With the ID of a thread that belongs to a dynamic workflow run, it stops nothing, which explains the stuck worker.

Retargeting the interrupt at the primary thread halts the main agent's turn, but it still ends no run. To end the comparison job itself, the tool sends a `user.message` asking the agent to stop its runs.